Imagine a PHP service whose order-lookup tool is about to run with no arguments at all after a streamed Claude API response. One known cause is tool input that streamed in as invalid JSON. Anthropic's PHP SDK returns such input as empty in the accumulated message, which makes validating it ahead of tool execution the application's job. The component with this behavior is `Anthropic\Lib\Streaming\MessageAccumulator`, the class that assembles stream events into the final message.